Lucia hard-coded the menus of her editor extension: a list of models, a list of commands, a list of helper agents. The lists drift out of date, and users pick entries that their session doesn't have.

A session built on the TypeScript Agent SDK can report these things itself through the `Query` object that `query()` returns.

```typescript
const init = await q.initializationResult();
const commands = await q.supportedCommands();
const models = await q.supportedModels();
const agents = await q.supportedAgents();
const servers = await q.mcpServerStatus();
const account = await q.accountInfo();
```

`initializationResult()` returns the full initialization result, including supported commands, models, account info and output style configuration. `supportedModels()` gives the available models with display info, `supportedAgents()` gives subagents as `AgentInfo[]`, and `mcpServerStatus()` gives the status of connected MCP servers as `McpServerStatus[]`. `accountInfo()` returns account information. From Agent SDK v0.3.216, the list from `supportedCommands()` reflects commands that change mid-session.